VoiceOver has a known limitation with text boxes in Claude Slides, the presentation template for Claude artifacts. In Chrome versions 150 to 152, and in Claude Desktop, the screen reader doesn't read text as you type it or move through it in a text box on a slide. To edit slide text with VoiceOver, use Chrome 153 or later.